The "Fillable fields" instructions in the pdf skill of anthropics/skills give Claude a four-step sequence for PDFs that have fillable form fields. Claude first extracts the field information, then converts the pages to PNG images and analyzes them to work out what each field is for. It next writes a `field_values.json` file with the values to enter, and finally produces the filled PDF. The three scripts, in order and run from the FORMS.md directory, are:

```
python scripts/extract_form_field_info.py <input.pdf> <field_info.json>
python scripts/convert_pdf_to_images.py <file.pdf> <output_directory>
python scripts/fill_fillable_fields.py <input pdf> <field_values.json> <output pdf>
```